Yasmin, a network engineer at a furniture retailer, likes to see every permitted address written out in her GitHub Enterprise Cloud organization's list. She prefers not to switch on a setting that admits installed apps automatically, but the developers' automated pull request reviews are being blocked.

The reviews come from Code Review for Claude Code, and IP restrictions may stop its Claude GitHub App from accessing repositories. One fix is IP allow list inheritance for installed GitHub Apps, which needs no manual configuration because the App registers its IP ranges. Yasmin can instead add the ranges to the GitHub allow list manually, taking them from the published Anthropic API IP addresses. The same published addresses serve for configuring other firewalls.

Code Review requires a Team or Enterprise plan and isn't available with zero data retention enabled.